Tracing who caused a regression, finding an expert for a customer question, and getting context on a decision are different needs, though each once began with finding whoever wrote the code. When every pull request is Claude-assisted, asking "Who made this change?" falls short. The fix Fiona Fung described at Code w/ Claude SF 2026 was to go a level deeper, identify the real need, ask Claude, and consider whether Claude can answer directly with more data and context. This was the Claude Code team's new norm for context gathering.